A middle school department chair oversees both science and social studies and wants to know whether tiered materials in the two subjects follow a common design. In Anthropic's k12-lesson-differentiation skill, found in the anthropics/k12-teacher-skills repository, they share a structure. Step 3 has Claude apply all eight differentiation rules from the subject's reference file to every differentiated lesson:

- R1: output structure
- R2: standard scope preservation
- R3: tier entry points
- R4: below-level scaffolds with a density cap
- R5: required pedagogical infrastructure
- R6: invisible modifications
- R7: within-level progressive scaffolding
- R8: scope/defaults

The content of the rules is subject-specific. Scaffold types, tier entry points and extension quality tests differ by subject, so the chair's science and social studies sets rest on the same eight-rule outline with different particulars.